**Onboarding conversation: when the Claude Approvals policy stops a pull request**

A new engineer, Lena, asked her mentor, Omar, about the titles she had seen beside the **Claude Approvals** check on her team's GitHub pull requests.

**Lena:** One of mine says **Held by a policy rule**. Which rule is that?

**Omar:** Open the check's summary, and the rule is there. Sometimes the title is **Held by** followed by the rule's purpose in quotes, and you handle that the same way. Ask whoever maintains the policy file what the rule needs, then push a fix.

**Lena:** How do I learn who that is?

**Omar:** Our rules are in `.claude/approvals.yml`. See who last changed it on the default branch.

**Lena:** Another one says **No rule applies to a changed file**.

**Omar:** You may also see **No rule applies to** with the file's name in quotes. In both cases, ask the maintainer for a rule that covers the file and has no `if`. Once that rule merges, rerun the Claude Approvals check on your pull request.

**Lena:** So I rerun after the rule merges?

**Omar:** Right, the merge comes first.

**Lena:** What about **This change breaks a policy file**?

**Omar:** That one calls for fixing the policy file, and so does **Default branch policy file cannot be used**. With either title, the policy needs its fix before the check can pass.